`type: "rbac_group_member"` identifies the object that links one user to one Claude Enterprise group in the Admin API. It also carries `rbac_group_id`, `user_id`, `email` and `created_at`:

```json
{
  "type": "rbac_group_member",
  "rbac_group_id": "rbac_group_01UvWxYzAbCdEfGhIjKlMn",
  "user_id": "user_01AbCdEfGhIjKlMnOpQrSt",
  "email": "jane@example.com",
  "created_at": "2026-07-09T18:00:00Z"
}
```

A `POST` to `/v1/organizations/rbac_groups/{rbac_group_id}/members` returns a single object of this kind, and a `GET` on the same path returns them in a `data` array, oldest first.